# How to page through List Workspaces results with cursors

The Claude API's List Workspaces endpoint (`GET /v1/organizations/workspaces`) uses cursor pagination. A cursor is the ID of an object, and the endpoint returns the page that sits next to that object in the list.

**1. Choose a page size.** Set `limit` to any number from 1 to 1000. If you omit it, each page holds up to 20 Workspaces.

```bash
curl "https://api.anthropic.com/v1/organizations/workspaces?limit=100" \
    -H 'anthropic-version: 2026-10-21' \
    -H "Authorization: Bearer $ANTHROPIC_API_KEY"
```

**2. Read the response envelope.** Alongside the `data` array of Workspace objects, the response includes `first_id`, `last_id` and `has_more`. When `has_more` is true, more results exist in the direction you requested.

**3. Move forward.** Take `last_id`, the final ID in `data`, and send it as `after_id`. The response is the page immediately after that object.

```bash
curl "https://api.anthropic.com/v1/organizations/workspaces?limit=100&after_id=$LAST_ID" \
    -H 'anthropic-version: 2026-10-21' \
    -H "Authorization: Bearer $ANTHROPIC_API_KEY"
```

**4. Move backward if needed.** Take `first_id`, the opening ID in `data`, and send it as `before_id` to get the page immediately before that object. One exception applies: a request that uses the `user_profile_ids[]` filter does not accept `before_id`.

**5. Stop.** End the loop once `has_more` is false. Both `first_id` and `last_id` are typed as a string or null, so check for null before reusing either value as a cursor.